**`tool_addition` by reference, `inline-tools-2026-09-15` by value**

`tool_addition`, in the Claude API beta `mid-conversation-tool-changes-2026-07-01`, works by reference, so it cannot say "same tool, different description". That matters under preserved thinking, where the `tools` set is part of what each thinking block's signature records. A reworded tool, or a connector whose tool list changes on reconnect, therefore has no natural append-only form in that beta. The `inline-tools-2026-09-15` beta, where available, lets the changed definition be sent by value.